Before agreeing to support a drug study, a hospital research pharmacist wants to check how the product will be stored, labeled and made ready, and what backup medicine is allowed. The draft came from the clinical-trial-protocol skill, a Claude Code skill in Anthropic's anthropics/healthcare repository. Its fixed table of contents puts all of this in Section 6, Study Intervention, which has five subsections:

```
6.1 Study Intervention(s) Administration
   6.1.1 Study Intervention Description
   6.1.2 Dosing and Administration
6.2 Preparation/Handling/Storage/Accountability
   6.2.1 Acquisition and accountability
   6.2.2 Formulation, Appearance, Packaging, and Labeling
   6.2.3 Product Storage and Stability
   6.2.4 Preparation
6.3 Measures to Minimize Bias: Randomization and Blinding
6.4 Study Intervention Compliance
6.5 Concomitant Therapy
   6.5.1 Rescue Medicine
```

The pharmacist reads 6.2.2 for labeling, 6.2.3 for storage, 6.2.4 for preparation and 6.5.1 for rescue medicine. The headings sit in these places because Step 2 of the skill tells Claude to use the table of contents exactly as given.